**The `async_tools` field as seen by code that didn't create the session**

`async_tools` is a field on the Claude Managed Agents (beta) session response, spelled `asyncTools` in Java and PHP and `AsyncTools` in C# and Go. It reflects the setting, fixed at creation, that lets the agent keep working while tool calls run. Code that handles a session created by someone else checks the field to select how it answers calls. In Python, for a session created with the setting enabled:

```python
print(session.id, session.async_tools.type)  # sesn_01... enabled
```